A farm cooperative's developer, Ingrid, maintains a long chain of rules that tries to work out which crop price a member is asking about before anything goes to Claude. Every new phrasing breaks a rule.

With tool use, the feature that lets Claude obtain data from outside its training, Claude makes that judgment. The second of its four steps is the tool request: Claude analyzes the question, decides that it needs additional information, and asks for the specific data it needs. Ingrid sends the member's question with instructions on how to get price data. If a member asks what barley is selling for today, Claude recognizes that it needs current information and requests the barley price. Her server still does the fetching from the pricing API or database, and her application sends the figure back so that Claude can finish the answer.